Rare-book dealers use a sourcing agent that checks shop catalogs one by one for a wanted edition. After many searches the conversation is mostly stale result pages, so the developer wrote a function that guesses which old lookups to delete before each request.

Context editing on Claude Platform covers this job. It launched in beta on September 29, 2025, as a set of strategies for managing conversation context automatically. The initial release supported one thing: clearing older tool results and tool calls when the conversation approached token limits. In the sourcing agent, those are the earlier catalog searches Claude requested and the pages that came back, which is the same material the hand-written function was trying to trim.

Thinking blocks were not part of that first release. Clearing them was added on October 28, 2025, as `clear_thinking_20251015`.